An on-call bot at a food-delivery startup pages an engineer each time logged security sign-offs disagree with current results. The developer wants a rule for when to wait.

The Compliance API's daily Security posture check gives each control a verdict of Match, Expected, or Look into. Act on a Look into only when the next run that reads the organization shows it again. A run that did not read the organization neither counts nor restarts the wait.

Three decision-table rows are exceptions. Row 6, where the Security posture page may show a failing check as Passed, is acted on at once. Rows 10 and 11, where the store lacks an activity, follow the placeholder rules: a placeholder stands in for what one source lacks and is kept apart from stored activities.